**Why one letter can cost 31 output tokens**

A sample Messages API reply from `claude-opus-5-6` held the single letter `C` yet counted 31 output tokens. The count is that high because thinking is billed as output, whether or not its content is visible. In that response it wasn't visible: the request hadn't asked for a summary of the thinking, which left the `thinking` block with `"thinking": ""`. A blank field is thus no sign of free or absent reasoning. The control for bringing the token count down is effort, set to a lower level.